Tool calls and their results travel on different message types in a Python Agent SDK stream, so code that tracks Claude's todos has to watch both. Calls to the task-tracking tools, in a session that has them, arrive on assistant messages: each is a `ToolUseBlock` inside `AssistantMessage.content`. Results come back on user messages, and a tracker checks both the message type and that the content is a list before iterating. The items it then picks out of `UserMessage.content` are `ToolResultBlock` objects.

```python
if isinstance(message, UserMessage) and isinstance(message.content, list):
    results = [b for b in message.content if isinstance(b, ToolResultBlock)]
```